The attach request in the Admin API can be resent without `transcripts_storage`, no matter which error refused the bucket in that field. This applies to customer-owned storage under Enterprise Frontier Safeguards (beta). Should Anthropic accept the shorter request, `safeguards_storage` is the only thing attached. It may instead return `transcripts_storage_required`, and then you either use a bucket that can receive Transcripts and Safety Cases or contact your Anthropic account team.